A QA automation product begins each session as a text chat and gives Claude control of a desktop only once the tester starts a run. The developer puts the computer use tool's whole definition into a mid-conversation system message, and the Messages API answers with a 400 error.

Defining tools by value is a Claude Platform beta behind the `inline-tools-2026-09-15` header, on models such as `claude-opus-5-6`. During that beta, neither the computer use tool nor the browser use tool can be defined inside a message, and the 400 error says so.

Declare those tools in the `tools` array and add them by reference instead. To withhold one until the run starts, declare it with `defer_loading: true`, then append a `role: "system"` message whose `tool_addition` block sets `tool` to `{"type": "tool_reference", "name": "..."}`.